**No unresolved tool calls in a sampling conversation**

A conversation in Model Context Protocol (MCP) sampling is meant to advance only after each tool call has been answered, to follow a steady request-response pattern, and to let provider APIs work on several tool uses at once while fetching results in parallel. All three outcomes come from one requirement, tool use and result balance, under which each tool use's `id` is matched by a result with the same `toolUseId`. MCP deprecated sampling, its way for servers to get LLM generations through a client, in version 2026-07-28. It SHOULD NOT be newly adopted, and present users SHOULD integrate directly with provider APIs.